An auction house logs each lookup that its appraisal assistant makes and wants to mark the ones that have not happened yet. Its developer hunts for a "pending" field in the Claude Messages API response and finds none. A server tool call (one that the API runs, such as web search) that is still waiting has exactly one sign: a `server_tool_use` or `mcp_tool_use` block without a result block. Once the call has run, a result block such as `web_search_tool_result` repeats the call's `id` in `tool_use_id`. For web search, this Python snippet takes `blocks` gathered from all responses in the turn, since a result can arrive later than its call:

```python
done = {b.tool_use_id for b in blocks if b.type == "web_search_tool_result"}
waiting = [b for b in blocks
           if b.type == "server_tool_use" and b.id not in done]
```